**Console or Admin API for EKS federation setup?**

An engineer has finished the cluster work for Workload Identity Federation, and the EKS pod now holds a projected token. What remains is telling Anthropic about it: a registered federation issuer, a service account and a federation rule. There are two ways to supply those values. One is to send them to the Admin API. The other is a guided flow in the Claude Console, which creates all three: visit the Workload identity page (`platform.claude.com/keys/workload-identity`), press **Connect workload**, and pick the **AWS** tile.